# Worked example: a Claude Code sign-in that won't save on a Mac

Priya starts Claude Code on her MacBook in the morning, and it reads her credentials from the macOS login keychain. The laptop sleeps over lunch. In the afternoon, still in the same session, she runs `/login`, signs in with claude.ai, and gets:

```text
Couldn't save your login. If your Mac's keychain is locked, unlock it and log in again.
```

**Reading the message.** Her claude.ai sign-in went through, but Claude Code couldn't write the result to its credential store, so the login is incomplete. Her situation matches a known macOS trigger: the login keychain locks, for example on sleep or idle, after Claude Code has already read or saved credentials there during the same session.

**First attempt.** Priya unlocks the login keychain and then runs `/login` again. That two-step sequence is the macOS fix. A colleague on another platform who saw `Couldn't save your login. Try logging in again.` would simply rerun `/login`.

**A harder variant.** Suppose Priya had seen a message starting `Couldn't save your login. Some saved sign-ins can't be read from your Mac's keychain.` She would again unlock the keychain if it was locked and try once more. If the failure persisted, she would log out and then log back in, using either `/logout` at the Claude Code prompt or this shell command:

```bash
claude auth logout
```

This step has a cost that she should know before taking it: logging out also signs her out of MCP servers and plugins.